**Add IP range**, a control in claude.ai's allowlist settings for Claude Enterprise, opens the input where an owner types the addresses to trust. Its Claude Console counterpart for Claude Platform is **Add entry**. Type one address or range, or several with commas between them, such as `203.0.113.5, 2001:db8::/32`, and press Enter. Finish by clicking **Save** and confirming. Because IP allowlisting (beta) denies covered requests from unlisted addresses, include every network that your servers, CI, and users connect from, along with the network you are on at that moment.